**Q: Curious about the plumbing: why would a data retention note for Claude's structured outputs have anything to say about tools?**

Because the two features share machinery. Strict tool use, which you turn on by setting `strict: true` on a tool, runs through the same grammar pipeline as structured outputs, the Claude Platform feature that holds a response to a JSON schema. The zero data retention (ZDR) terms for structured outputs, whose eligibility is "qualified", therefore extend to strict tools.

For a request with a strict tool, those terms read as follows:

- Prompts and Claude's outputs are not stored.
- The JSON schema alone is cached, for up to 24 hours since its last use.
- Restrictions apply to Covered Models.